During a cleanup of an older Claude Platform codebase, two search terms reveal code with a documented upgrade path. A match in the Computer Use integration means following the steps toward `computer_toolset_20260801`, and the string to search for is `computer_20251124`. A match in code that calls the Skills API points to that API's own migration steps, and the string in that case is `skills-2025-10-02`.